Omar, a site reliability engineer, assumed Claude Code would carry on after a claude.ai usage limit. Hours later he found it had stopped waiting and his task was unfinished.

The `Notification` hook matcher `quota_auto_resume_disabled` (Claude Code v2.1.234 or later) reports this outcome. It fires when Claude Code ends its wait for a claude.ai usage limit without continuing the task, for one of these reasons:

- During a wait that Claude Code started on its own, `autoContinueAtUsageLimit` was turned off or the reset moved more than 24 hours away.
- The continued task kept hitting the limit.
- The continuation was blocked before it reached the model.

It stays silent when Omar presses `Esc` or `Ctrl+C`, or picks **Don't continue automatically**.

On Linux, the hook's shell command goes in `~/.claude/settings.json`:

```json
{
  "hooks": {
    "Notification": [
      {
        "matcher": "quota_auto_resume_disabled",
        "hooks": [{ "type": "command", "command": "notify-send 'Claude Code' 'Task was not resumed'" }]
      }
    ]
  }
}
```